**A generated landing page and a generated logo**

Picture an eval in which one case returns an HTML landing page and another returns an SVG logo, and both need to appear on an extra page beside `report.html`. Under the `claude-api` skill's rules for custom eval and hillclimb pages, neither is pasted into the page's own markup. The logo is displayed through an `<img>` element and nothing else. The landing page is attribute-escaped and placed in the `srcdoc` of an `<iframe>` whose `sandbox` attribute is left without any `allow-` flag.

```html
<iframe sandbox srcdoc="&lt;p class=&quot;hero&quot;&gt;Welcome&lt;/p&gt;"></iframe>
```